`claude.ai Slack` is the name Claude Code uses for the claude.ai Slack connector, and it shows the general rule: a claude.ai connector's name starts with `claude.ai`. You need the full name when you authorize or reconnect a connector in a Remote Control session, which is a local session driven from a phone or browser. Quote it in the shell command, and leave the quotes off in the slash command:

```bash
claude mcp login "claude.ai Slack" --no-browser
```

```text
/mcp reconnect claude.ai Slack
```